Claude's Message Batches API runs under a separate set of rate limits that all models share. One is a requests per minute (RPM) limit to all API endpoints. The other limits how many batch requests, the individual parts of a Message Batch, can be in the processing queue at the same time. Ramp limits, which cap how fast an organization's token usage on a model can grow, don't apply to the Message Batches API.